# How to Prepare a Litigation Hold Notice with `/legal-response`

This procedure follows the `/legal-response` skill in Anthropic's Legal Productivity Plugin. A discovery hold, also called a litigation hold, tells custodians (the people who need to preserve material) what to keep. The output is not legal advice and should be reviewed by qualified legal professionals before sending. The skill also checks escalation triggers first, and Claude is told not to generate a templated response if one applies.

1. **Run the command.** Invoke `/legal-response hold` or `/legal-response discovery-hold`.
2. **Identify the kind of notice.** The skill recognizes four: an initial hold notice to custodians, a hold reminder or periodic reaffirmation, a hold modification that changes scope, and a hold release.
3. **Supply the details.** Claude is told to ask for the matter name and reference number, the custodians, the scope of preservation (date range, data types, systems), the outside counsel contact and the effective date.
4. **Check the key elements.** A hold template should carry the matter name and reference number, clear preservation obligations, the scope (date range, data types, systems, communication types), a prohibition on spoliation, a contact for questions and an acknowledgment requirement.

The skill's example structure marks variables with double braces:

```
Subject: LEGAL HOLD NOTICE - {{matter_name}} - Action Required

PRIVILEGED AND CONFIDENTIAL
ATTORNEY-CLIENT COMMUNICATION

Dear {{custodian_name}},

You are receiving this notice because you may possess documents, communications, or data relevant to the matter referenced above.

PRESERVATION OBLIGATION:
Effective immediately, you must preserve all documents and electronically stored information (ESI) related to:
- Subject matter: {{hold_scope}}
- Date range: {{start_date}} to present
- Document types: {{document_types}}

DO NOT delete, destroy, modify, or discard any potentially relevant materials.

[Specific instructions for systems, email, chat, local files]

Please acknowledge receipt of this notice by {{acknowledgment_deadline}}.

Contact {{legal_contact}} with any questions.
```